A developer on a marina's berth-booking API, written in Go, saw an example that fills a struct directly from Claude's answer and tries to reproduce it with `client.Messages.New`. The example used a different method. In the Claude Go SDK, structured outputs (Claude's reply constrained to a JSON schema) can be reached in two ways, and they differ in stability.

Passing a Go struct as the schema is in beta and goes through `client.Beta.Messages.New`, where the SDK generates the schema and unmarshals the response. The stable `client.Messages.New` takes a raw JSON schema instead, a description like this one:

```json
{
  "type": "object",
  "properties": {
    "name": {"type": "string"},
    "email": {"type": "string"}
  },
  "required": ["name", "email"],
  "additionalProperties": false
}
```

The marina developer can switch to the beta method to keep the struct, or stay on the stable method and supply the schema.